Marco manages a payments team and wants to show his engineers what they could actually type when something breaks. He needs realistic requests covering the life of an outage.

The incident.io plugin listing in the Claude marketplace gives four uses, each with a sample prompt.

To respond to an incident: "We're seeing elevated 500s on checkout. Open an incident, page the on-call, and start a timeline."

To investigate what happened: "Summarize incident INC-142: what was the impact window, what did we change, and what's still open?"

To check on-call and escalations: "Who's on call for payments this week, and what's the escalation path if they don't respond?"

To author response documentation: "Draft a runbook for database failover based on how we handled the last two incidents."

Marco can share these four prompts as starting points and swap in his own services and incident numbers.